**When a Zoom Video SDK cloud recording doesn't start on Windows**

A cloud recording that fails to start has one listed cause in the Zoom plugin's Windows Video SDK guide (anthropics/knowledge-work-plugins): the session is not fully joined. The remedy the guide gives concerns timing. The application holds back the call below, made on the example's `RecordingManager` wrapper, until the join has been reported:

```cpp
recordingManager->StartRecording();
```

A comment in the guide's code marks the right moment with the words "Safe to start recording now". That moment is the delegate's `onSessionJoin` callback.